# Deciding whether to take AI Fluency for Scientists (beta)

AI Fluency for Scientists is a Claude Academy course, currently in beta. It is a structured program that teaches scientists how to approach their work in an AI-fluent way. Four checks show whether it fits.

**Your field.** The course is written for working scientists in the life sciences, whether bench, computational or clinical. It requires no AI experience, so a researcher who has never used an AI tool can start with it.

**Your time.** There are 40 lessons, about 3 hours in total, and a single lesson takes 2 to 7 minutes. Most lessons are hands-on exercises in Claude.

**The skills you want.** Take the course if any of these three outcomes matches a need you have:

- getting help analyzing sensitive data without sharing the data
- asking for answers you can check, with the code, assumptions and sources shown
- handing off a whole workflow and testing whether you can trust the result

**What you want to have at the end.** Learners build three things:

| What you build | What it does |
|---|---|
| A workspace | Claude already knows your research, so you stop explaining it |
| An agent | Finds the new papers in your field and reports to you every week |
| A five-task benchmark | Shows whether a new model is better at your work |

One limit matters to anyone who wants a marker of completion: AI Fluency for Scientists awards no completion badge.